**I've heard that with `/feature-dev`, Claude goes and reads the important files itself instead of relying only on what the exploring agents report. True?**

That's right. During the Codebase Exploration phase of the `/feature-dev` command in the Feature Development Plugin, each code-explorer agent (one of the agents Claude launches to trace through the code) should include a list of 5-10 key files to read. Once the agents return, Claude is asked to read all the files they identified in order to build deep understanding. It then presents you with a comprehensive summary of the findings and the patterns discovered.